**Q: My connector is listed in `.mcp.json`, so the ip-legal setup should count it as connected, shouldn't it?**

No. The cold-start-interview skill of the ip-legal plugin, in Anthropic's claude-for-legal repository, draws a line between two states. A connector listed in `.mcp.json` is *available*. A connector that is actually responding is *connected*. The skill warns that these are different and that "confusing them destroys trust." Its instruction to Claude is to check what's actually connected, not what's configured. Your entry in `.mcp.json` therefore makes the connector available only. To report it as connected, Claude is told to get a successful response from a test, such as a simple MCP list or search call.